`glob` and `grep`, when offered as dedicated read-only tools in an agent built on the Claude API, can be marked parallel-safe. The harness, meaning the developer's code that handles Claude's tool calls, then knows they can run concurrently. Routing the same actions through bash removes that knowledge: a parallel-safe `grep` is indistinguishable from a parallel-unsafe `git push`, so the harness must serialize them.